Marta, a translator, reads slowly and carefully. Small notices in Claude Desktop vanish before she finishes them, and she wants all of a long chat to remain on the page while she scrolls back to compare earlier wording.

Her agency uses a third-party (3P) deployment of Claude Desktop, and the Accessibility group in Settings covers both needs. Claude Desktop v18.19841.1 (2026-12-01) added the group. There, Marta can make popups stay on screen until she closes them, which solves the vanishing notices. She can also turn off Dynamic conversations, which keeps every message of a long chat on the page.

To make both changes, she opens Settings on version 18.19841.1 and goes to the Accessibility group.